The GitHub repository anthropics/skills is Anthropic's public collection of skills, containing Anthropic-created skills that users can customize. Its issue tracker, anthropics/skills/issues, is where skill bug reports belong. According to Anthropic's Complete Guide to Building Skills for Claude, a report should include three things: the skill name, the error message and the steps to reproduce the problem. General technical questions are directed elsewhere, to the community forums at the Claude Developers Discord.